**Q: Experienced with Managed Agents, but unsure on one edge: if an admin shrinks our workspace's allowed regions, do running sessions on a pinned agent get grandfathered?**

No. In Claude Managed Agents, an `inference_geo` pin (the geography set on an agent for its model requests) is validated at three points: when the agent is saved, when a session is created, and on every turn. If the workspace's `allowed_inference_geos` is narrowed so that the agent's pinned geography is no longer allowed, new sessions from that agent are blocked, and a session already running has its next turn refused. Because the check repeats on each turn rather than only at startup, the pin is usable as a residency control.